Architects using a permit-prep app ask question after question about one city's building code, and the whole code travels with each request. Prompt caching on the Claude Messages API lets the API resume from that unchanging prefix, which reduces processing time and cost.

In the Python SDK, `system` becomes a list of text blocks, with instructions first and the document last:

```python
import anthropic

client = anthropic.Anthropic()

response = client.messages.create(
    model="claude-opus-5-6",
    max_tokens=1024,
    system=[
        {"type": "text", "text": "You help architects read building codes."},
        {
            "type": "text",
            "text": "Here is the full building code: [full text]",
            "cache_control": {"type": "ephemeral"},
        },
    ],
    messages=[{"role": "user", "content": "What are the rules for stairwells?"}],
)
```

The `cache_control` marker on the document block is the cache breakpoint. Everything in the system message up to it, instructions included, is cached as one prefix. The architect's question follows the breakpoint and stays uncached. By default the entry has a 5-minute lifetime.